**The three-lever space: model, effort, thinking**

The model x effort x thinking space is searched as a whole when a Claude API workload is tuned for latency on an eval. The reason is that the levers trade against each other: a larger model at lower effort can beat a smaller one at higher effort on both axes, and the reverse can also happen. The sweep therefore includes models above the current one as well as below it. Every other lever is held at its baseline setting, meaning its value in the current setup.